List prices for Claude Opus 5.5, per million tokens, are $4 USD for input, $20 USD for output, $5 USD for a write to the 5-minute prompt cache, $8 USD for a write to the 1-hour prompt cache, and $0.20 USD for a cache read. Anthropic's cache duration measurement of September 19 and 20, 2026, applied these rates to the `usage` fields of each Messages API response to compute session cost. The cache-read price differs by model, so $0.20 USD is not a platform-wide figure.